**Labelling a mystery workspace before a chargeback report goes out**

A cost breakdown by workspace for a Claude Console organization can list a `wrkspc_` ID that matches none of the teams' known workspaces. One candidate is the organization's default workspace, since the Usage and Cost Analytics API (beta) reports it under its own real ID. To confirm, look up the `workspace_id` with Get Workspace. The default workspace answers with `"name": "Default"`.